Long sessions are normal in a screenwriting feedback tool, where a writer and Claude trade notes on a script for an hour. Each request repeats everything said so far, and the developer would like to send only the latest note. He also hopes to delete the table where the app stores chats.

Message threads, a beta feature of the Messages API, address the first wish. The Messages API is stateless by default, but with a thread the API can keep the conversation, so each later request sends only the new messages.

The table has to stay. A thread is best-effort and short-lived, and the application still keeps the whole conversation itself. An app should plan for a thread to expire 5 minutes after the last response that the API stored. The developer's design is to use the thread for follow-ups while saving every turn in his own database.